The risk is impersonation: another person gets signed in as your user. It arises with software that kicks off a Claude login and then waits to learn the outcome, for example a desktop editor, a mobile app or a terminal utility. The protection is to finish the sign-in on the machine or phone where that waiting app is running. Anthropic states this as a warning on Step 1 of Sign in with Claude, a beta feature of Claude Platform.